For an onboarding guide, Theo had written out a series of clicks for finding the team's lint plugin in VS Code. New hires kept picking the wrong entry, and he wanted one line that they could paste into the Claude Code chat.

Claude Code 2.1.353 (December 18, 2026) added two forms of a command to the VS Code extension, and each opens that plugin's install step:

```text
/plugin install <plugin>@<marketplace>
/plugin install <plugin> --marketplace <source>
```

The first form names the plugin and its marketplace joined by `@`. The second names the plugin and gives a marketplace source after `--marketplace`. Theo fills in his team's values and puts one line in the guide. He notes that the command opens the install step, where the new hire completes the installation.